# Worked example: the `main()` of a Zoom local recorder on Windows

The partner-built Zoom plugin in Anthropic's knowledge-work-plugins repository includes a local-recording guide for the Zoom Meeting SDK on Windows. Its complete integration example is a `main()` function that pumps Windows messages while watching for `zTscoder.exe`, the encoder that Zoom uses to convert a stopped recording to MP4. `IsProcessRunning` is a helper from the same guide that reports whether a named process exists.

The first part loads configuration, initializes the SDK and runs the message loop, raising a flag whenever the encoder is seen:

```cpp
LoadConfig();
InitSDK();

MSG msg;
const std::wstring encoderProcess = L"zTscoder.exe";

while (!g_exit && GetMessage(&msg, nullptr, 0, 0) != 0) {
    TranslateMessage(&msg);
    DispatchMessage(&msg);
    if (IsProcessRunning(encoderProcess)) {
        encoderHasStarted = true;
    }
}
```

A second loop follows, because an app has to let the encoder finish after `StopRecording()`. It polls every second and handles the file once the process has gone. Teardown happens afterwards:

```cpp
while (encoderHasStarted && !encoderFinished) {
    if (!IsProcessRunning(encoderProcess)) {
        encoderFinished = true;
        processRecordingFile();
    }
    Sleep(1000);  // Check every second
}

if (meetingService) DestroyMeetingService(meetingService);
if (authService) DestroyAuthService(authService);
CleanUPSDK();
```

If the encoder was never seen during the message loop, `encoderHasStarted` stays false and the program goes straight to cleanup.

The finished recording lands in the user's Zoom recordings folder. By default that folder is `%USERPROFILE%\Documents\Zoom\`, and each recording sits in a meeting subfolder of the form `Meeting ID - Date/`. For the exact path, the SDK supplies it in the `onRecording2MP4Done()` callback.